**Stakeholder impact analysis in the Claude Cookbook "Basic workflows" notebook**

"Basic workflows" is a Claude Cookbook notebook, published by Anthropic on December 19, 2024, that shows three multi-LLM patterns in Python: prompt-chaining, parallelization and routing. Its parallelization example is a stakeholder impact analysis. Each stakeholder group gets its own LLM call asking how market changes will affect it, and those calls are processed concurrently. The notebook labels its implementations as samples meant to demonstrate core concepts, so the code teaches the pattern and is not production code.